User Management is the admin permission area in Claude Enterprise custom roles that concerns the organization's members. Setting it to "Can view" gives read-only access to the Members page. Setting it to "Can manage" lets the member invite people, change member roles, remove members, and manage pending invitations. As with other admin permissions, it is configured on the role's Permissions tab and applies only to members whose role is set to "Custom."